# Rollout checklist: preinstalled Claude Code on Linux SSH hosts

This list is for administrators about to set `sshHostProgramsPreinstalled` to `true`. The key makes Claude Desktop run its remote server and Claude Code from preinstalled copies on the host during SSH remote sessions.

- [ ] **List the hosts.** Once the key is on, Claude Desktop refuses non-Linux hosts and any Linux host without a version that it accepts.
- [ ] **Look for running work.** On a refused host, an existing remote server and its work keep running, yet devices with the key on can no longer connect to it.
- [ ] **Match versions.** Claude Desktop 19.39161.1 or later also accepts older copies of the programs. Earlier releases need exactly one version of each.
- [ ] **Plan for updates.** Claude Desktop starts the preinstalled Claude Code with background updates turned off.
- [ ] **Warn Amazon Bedrock users.** With the key on, `/resume` can't resume a session that is saved on the host.
- [ ] **Check memory settings.** Apart from the key, with Claude Desktop 18.57950.2 or later, Claude Code may fail to start on a Linux host where `vm.overcommit_memory` is `2`, or at some `ulimit -d` values under 7 GB.
- [ ] **Review any launcher.** Where `vm.overcommit_memory` is `2`, Claude Desktop sets the variable below so that Claude Code reserves less memory. A launcher that starts Claude Code on that host has to pass it on. If the launcher runs its own copy of Claude Code, or locates Claude Code itself, set the variable in the launcher before updating that copy.

```
BUN_JSC_structureHeapSizeInKB=524288
```